**`<file>: changed while it was read` in Claude Code**

`<file>: changed while it was read` tells you that the named file changed while Claude Code was reading it. The recovery depends on what printed the message. If it came from the plugin validation command, run that command again:

```
claude plugin validate
```

If the message appeared in any other way, restart the Claude Code session.